A ski resort's snow-report bot tracks which events from its Claude agent it has already handled. Messages, tool calls and status changes are different kinds of event, and the developer wants one piece of code that gets an identifier from any of them.

In a Claude Managed Agents session, `id` is a cross-variant field: it is shared across the event kinds. Code written with the Java SDK reads it from the raw JSON returned by `_json()`:

```java
import com.anthropic.core.JsonValue;
import java.util.Map;
import java.util.Optional;

for (var past : client.beta().sessions().events().list(session.id()).autoPager()) {
    Optional<Map<String, JsonValue>> obj = past._json().orElseThrow().asObject();
    String id = obj.orElseThrow().get("id").asStringOrThrow();
}
```

`asObject()` yields an optional map of fields, and `asStringOrThrow()` turns the `id` entry into a string. All three imports are needed. Live events from the beta `streamStreaming(...)` call are read the same way, with `event._json()`.